A CTO preparing a planning meeting wants a simple vocabulary for how far her teams have come with AI agents and how far they intend to go. Anthropic's "The path to an AI-native SDLC" (December 17, 2026) describes three general maturity stages, each defined by what people do:

- Crawl: people prompt
- Walk: people approve
- Run: people set limits and/or policies

The stages are used in Step 2, "Find your bottleneck". After identifying the stage of the software development lifecycle with the longest wait, a team determines which maturity stage it is at currently and what its desired end state is. A team whose engineers prompt Claude is at Crawl, and a team whose people set limits and/or policies is at Run.